**When an eval case includes a picture, file or link**

Some cases for a Claude-powered app involve more than text: an image, a file or a URL accompanies the prompt. To have the `/claude-api hillclimb` report show it beside the prompt, give the `results.jsonl` row an entry with a `kind` of `"image"`, `"file"` or `"url"`, a `ref` and an optional `alt`. Such entries form the optional `attachments` list. Free-form key-value details meant for the transcript header go in a second optional key, `meta`.